**Why an empty SSH allowlist may not turn sessions off**

An administrator might deploy an empty `sshHostAllowlist` to disable Claude Desktop SSH sessions and find that some hosts remain reachable. This can happen when Desktop is combining the host lists of all admin sources, because a match in any single list can be enough to allow a host. Hosts named in another admin source can then stay available despite the empty array. The combining is triggered when the highest-ranked admin source sets `managedSourcesBehavior` to `"merge"`.